Change plans produced under Anthropic's deck-refresh skill end with a FLAGGED block for figures that may be derived from a changed value but are not in the user's mapping. The skill's illustrative example reads:

```
FLAGGED — possibly derived, not in your mapping:
  Slide 3  — "+15% YoY" (growth rate — stale if base year didn't change?)
  Slide 7  — "12% market share" (was this computed from $485M / market size?)
```

Claude is told to flag these second-order effects. It should neither fix them silently nor leave them silently.